# Case study: a transcript summarizer outgrows its roster

A team runs a Claude Managed Agents (beta) agent, off Amazon Bedrock, that summarizes interview transcripts. It was built on `{"type": "coordinator", "agents": [summarizer.id]}` and handled a dozen transcripts per job. Jobs now bring 400.

A session holds 25 child threads at once, so the roster (the list of agents the coordinator delegates to) would have to take the transcripts in batches. One step repeated across hundreds of items is the case for dynamic workflows: the agent writes a program that runs many agents in phases, and the server executes it as a workflow run that finishes all the pieces without batching. Since the run proceeds in the background, the coordinator can do something else or end its turn meanwhile.

The `coordinator` type cannot start runs, so the team moves to `multiagent_20261001`, which Bedrock would have refused. Both values below go into a single `agents.update()` with the Python SDK:

```python
system = ("You summarize interview transcripts. "
          "For a large set of transcripts, start a workflow run.")
multiagent = {
    "type": "multiagent_20261001",
    "subagents": {"type": "enabled", "predefined_agents": [summarizer.id],
                  "inline_agents": {"type": "disabled"}},
    "workflows": {"type": "enabled", "predefined_agents": [summarizer.id],
                  "inline_agents": {"type": "disabled"}},
}
```

The old `agents` entry keeps its form under `subagents.predefined_agents`; an advisor entry, had there been one, would have become `advisor: {"type": "enabled", "model": ...}`. Disabling both `inline_agents` members, and naming the summarizer again under `workflows`, confines the work to the listed agent as before.

Every agent in a run consumes tokens, so new sessions get a budget, here $25 expressed in cents:

```python
session = client.beta.sessions.create(
    agent=orchestrator.id, environment_id=env.id, async_tools={"type": "enabled"},
    budget={"type": "limit", "max_list_cost": {"amount": "2500", "currency": "USD"}},
)
```